**Q: A script in my session calls the Claude API with our Claude Console key and gets a 403 behind the self-hosted Agent Proxy. It's our own key, and claude.ai allows other organizations' keys. What's wrong?**

Sessions run in your claude.ai organization, so Console keys count as another organization's, and that claude.ai setting doesn't apply to sessions behind Claude Code's self-hosted Agent Proxy.

Add the Console organization's full ID (UUID) to `SELF_HOSTED_AGENT_PROXY_EXTRA_ALLOWED_ORG_IDS` on every copy of the proxy, then restart it. The variable has no default and holds comma-separated IDs of other Anthropic organizations whose API keys programs in sessions can use. The ID is at platform.claude.com/settings/organization.

List only organizations you control, because every session behind the proxy can send data to a listed organization. Some calls can still fail, and programs that need them should run outside the session.